**Briefing: Account, Channel and Event Tools in the Restream Plugin**

**What it is.** Restream appears among the plugins in the Claude marketplace, at claude.com/marketplace/plugins/restream, where it is offered for creating and managing live streams on 30+ destinations without leaving Claude.

**What it reaches.** The listing claims support for scheduling, broadcasting and managing streams on 30+ platforms. YouTube, X, LinkedIn and Twitch are the four that it names as examples.

**Account and channel tools.** Four tools concern the user's account and channels. `get_current_user` is the account tool, and `list_channels` is named for listing channels. The remaining two are the only tools in the plugin whose names begin with `check`: `check_channel_api_access` refers to a channel's API access, and `check_event_channels_activation` refers to the activation of channels for an event.

**Event tools.** Seven tools handle events. A user makes an event with `create_event` and changes it with `edit_event`. Events are looked up with `get_event` and listed with `list_user_events`. For an event's destinations, the plugin supplies `list_event_destinations` and `edit_event_destination`. External scheduled broadcasts have a tool of their own, `enable_event_external_scheduled_broadcasts`.

**How the groups meet.** The name `check_event_channels_activation` joins the two groups, since it mentions both an event and its channels. Together, the four account and channel tools and the seven event tools make up 11 of the 24 tools that the listing shows.